**Resuming with the full conversation after a thread fails**

A paused turn can be resumed in a new message thread, or with no `thread` parameter, by sending everything that the continue request omitted. The request contains the earlier turns, the turn's complete blocks, `system` and `tools`, and it reuses the token and the beta headers unchanged. Opening a new thread doesn't lift the restriction on which fields can change. In the Claude API's Resumable Messages beta, these rules supplement the thread error table, which governs a continue request whose `error_code` begins with `thread_`.